**Which terms cover an Outlook.com account connected to Claude?**

Consider a person on the Pro plan who links an Outlook.com account to Claude and wants to know which legal terms cover the link. The answer is the same on Free, Pro, Max, and Ultra plans: a personal Microsoft account connected through Claude's Microsoft 365 connector falls under two Anthropic documents, the Consumer Terms of Service and the Privacy Policy.